Tariq's support bot for a furniture retailer is set up so that a backup model can answer on the server side. He wants to count the replies that actually came from the backup.

The Claude beta Messages API signals this in `usage.iterations`, the per-iteration token breakdown. A `BetaFallbackMessageIterationUsage` entry reports token usage for the fallback-model attempt of a server-side fallback request, and its presence means that a fallback model served the response.

It is the terminal entry of a fallback-served turn. When the output of a fallback hop (an attempt by a fallback model) is the returned message, the entry for the iteration that completed it carries this type in place of `message`. A declined hop produces `message` entries, and so do the serving hop's earlier tool-loop iterations. Tariq should test for the presence of the fallback entry, since `message` entries can appear alongside it.